What should a backend do in a Zoom CoBrowse SDK integration? Mint tokens, handle routing and, optionally, perform auditing. Session creation is something the SDK already owns, so the server should not be given its own invented version of it. This division of work is recommended in "Common Issues", the troubleshooting file that ships with the cobrowse-sdk skill of the partner-built Zoom plugin for Claude.